# Administrator questions: when does Claude Code run without the launcher?

A corporate launcher is the script that Claude Code puts in front of processes started from its own binary. It is configured with `CLAUDE_CODE_PROCESS_WRAPPER` (v2.1.208 or later) or the `processWrapper` setting (v2.1.210 or later). Earlier versions ignore these and apply no launcher.

**If the script can't run, does Claude Code fall back to an unwrapped process?**
No. On a version that supports the launcher, Claude Code declines to start the process. An unusable value has the same outcome, and Claude Code states the reason.

**Does that hold on Windows?**
It doesn't. The variable is ignored on Windows and processes start unwrapped, so count those machines as uncovered.

**Can I chain a setup command into the value with `;` or `|`?**
The value isn't a shell command. Unquoted operators such as `;`, `|`, `&`, and `$(` produce a configuration error, and neither variable expansion nor globbing takes place. Put setup work in the script, before its closing `exec "$@"`.

**I pushed the setting to machines I can't restart. What happens to their background services?**
The first session that starts after the push automatically retires any leftover unwrapped on-demand service. A machine on which nobody starts a new session holds on to its unwrapped service until someone does.

**How do I tell which state a machine is in?**
Run `claude daemon status` from the shell, or `/status` in a session and read the Self-exec entry. Both give the resolved launch command and flag a running background service that doesn't match it.